# Claude Science on Team and Enterprise plans: an Owner's checklist

On Team and Enterprise plans, many Claude Science problems are ones that members refer to an Owner, the role that controls the relevant organization settings. This checklist pairs each report with what the Owner looks at.

**"I can't find Claude Science."** Confirm whether Claude Science is on for the organization. It's in beta, and some Team and Enterprise organizations don't have it available yet.

**"Claude doesn't use the Claude Science plugins."** One thing to check is **Create and edit files**, which some accounts call **Code execution and file creation**. People on Pro, Max, or Ultra plans check it themselves in **Settings > Capabilities**, but on Team and Enterprise plans an Owner controls it.

**"Claude can't reach a website or database."** Open **Organization settings > Capabilities** (claude.ai/admin-settings/capabilities) and verify that two toggles are on:

- **Allow network egress**
- **Allow plugin-listed web requests**

If a plugin update added the site, you may need to allow it on the same page. If the site is covered by a plugin that the member doesn't have, you may need to add that plugin before the member can. Searching scientific databases and other websites may not be available for your organization.

**"No plugin covers the site I need."** Members on Team and Enterprise plans bring this request to an Owner. The self-service route, looking for allowed websites or allowed domains in **Settings > Capabilities**, is for Pro, Max, and Ultra plans.